The "Trend Confidence Score" is a rating requested by the `/market-trends` slash command in the research-agent demo of anthropics/claude-agent-sdk-demos. It takes one of three values, High, Medium or Low, and is to be given for each identified trend. The request is the closing line of the command's prompt:

```markdown
Include a "Trend Confidence Score" (High/Medium/Low) for each identified trend.
```